**I deployed the managed settings file for Claude for Government. Will Claude Code now pick up what we configured on the Config page?**

Deploying the file is not enough by itself. With Claude for Government, where Claude Code is in early access, the organization's settings reach the Claude Code command-line tool only through a gateway sign-in. The managed settings on the device send the user to the **Cloud gateway** sign-in screen, and the organization's settings arrive after the user signs in there.

From then on, Claude Code fetches the organization's settings before each start and again hourly while it runs. To check delivery, run `/status` inside Claude Code after sign-in and look for **Enterprise managed settings (remote)** under **Setting sources**.